**One long conversation or many separate ones**

Two situations strain Claude's size-limited context. In the first, a single chat grows too long to fit; Claude summarizes it, the summary stands in for the history, and the chat goes on. That is compaction. In the second, a detail has to be available in a later, separate conversation; Claude writes it down, and the note is added back at the start of the next session. That is written memory.